Selecting two platforms at once in a TRES Finance ledger link is written `?platforms=ethereum,bsc`, a single key with comma-separated values. Spelling it as `?platforms=ethereum&platforms=bsc` is forbidden, and that holds for every multi-select filter. On/off filters follow a separate rule: they show up only when true, as in `?showSpam=true&missingFiat=true`, and `=false` is never emitted. Both conventions come from tres-ledger-link, the link-building skill in the TRES Finance plugin for Claude Code.